# Decision guide: incomplete or hard-to-verify RFQ content

Some requests for quotation (RFQs) arrive with material missing, or in a form that needs a person to check it. This guide sets out what the customer-inquiry-intake skill, part of Anthropic's Claude for Manufacturing plugin, tells Claude to do in those cases.

**If the RFQ is a spreadsheet and no drawings came with it,** Claude extracts what is there, working from column headers that are the customer's own. The skill's example is a spreadsheet with 40 line items. Drawings that did not arrive are not to be invented.

**If the RFQ is a phone photo of a marked-up print,** Claude extracts what is visible and marks the line for human review.

**If a tolerance would have to be inferred,** Claude does not infer it. The rule is "Never infer a tolerance from a drawing", and it extends to a photograph of a drawing.

**If a `specs` entry has no source reference,** the entry is not permitted.

**If a field has been extracted,** it carries the file and the page it came from. This provenance lets the estimator verify the value without re-reading the whole package, and the skill says it is what separates a useful extraction from one that must be checked from scratch. For that reason `field_sources` is a required field, and the consumer of the extraction blocks on it. The skill's stated reasoning is that an estimator unable to trace one number will re-derive every number, so the extraction saves no one any work.